**Verifying a tunnel release comes before deploying it**

Verification of a release is the step to complete before you deploy the MCP tunnel stack for Claude Enterprise. It does not vary by deployment method. An operator using Helm on Kubernetes follows the same step as an operator using Docker Compose on a Linux host, so neither method has a variant of its own to learn.